# Troubleshooting the Amplitude connector in Claude Tag

**Claude reports HTTP 429 from Amplitude.** On the API key route, this is Amplitude's rate-limit error. Amplitude limits its REST APIs per project, with a cap on concurrent requests and an hourly budget. Queries that span more days or more segments cost more, and Claude draws on the same budget as the project's other API clients. Narrow the date range, drop a group-by, or ask again later. Amplitude's Dashboard REST API documentation lists the current limits.

**A write request can't authenticate.** This is expected when the API key credential is restricted to `GET`. The Agent Proxy, which injects the credential at the network boundary outside the sandbox, attaches the key pair only to `GET` requests under `/api/`. Writes and user-deletion calls fall outside that restriction and never get the keys.

**The secret key's value is gone.** Amplitude displays a secret key once and can't show it again. Someone with the Manager or Admin role in Amplitude has to generate a new one and copy it right away. Keep that key dedicated to the connector and give it a name that identifies Claude, so that rotating or revoking it leaves the keys of other tools alone.

**A member's own Amplitude connection works in a DM but not in a channel.** A personal Amplitude connector on claude.ai is separate from the connector that Claude holds for the organization, and it applies in one-to-one DMs. In a channel, Claude can use the personal connector for that member's own tasks only after the member allows it.